An IT administrator is puzzled that an employee who moved out of the sales group at lunchtime still seems to count toward sales in that day's skill report.

That is how the `rbac_group_id` filter works on the Claude API's Get Skill Usage endpoint (Claude Enterprise plan, `read:analytics` API key). It uses time-of-usage attribution: a user matches if they held the RBAC group at any point during each covered UTC day, whatever their membership is now.

```
GET /v1/organizations/analytics/skills?filter[]=rbac_group_id:{id}
```

For `{id}`, the administrator can supply the tagged form, `rbac_group_...`, which appears in responses and is also emitted by the spend-limits API, or a bare group UUID. The employee belonged to sales for part of that UTC day, so the match is correct.